# Following one request through Claude Managed Agents on Amazon Bedrock

A Python program that uses the Claude Managed Agents beta on Amazon Bedrock begins with two lines:

```python
from anthropic import AnthropicBedrock

client = AnthropicBedrock()
```

No key appears in the code, because the client looks for credentials through the default AWS credential chain. Three things in the environment have to be right first. The credentials should belong to an IAM role. `AWS_REGION` should name a region where Claude Managed Agents is available. `AWS_BEARER_TOKEN_BEDROCK` should be unset, which lets the client sign with the AWS credentials.

The signed request travels to `https://bedrock.{region}.amazonaws.com/anthropic`. That address belongs to Amazon Bedrock, and AWS is the company that operates the beta there and bills for it. The other Claude Managed Agents guides are written about the Claude API, so their steps need a check for Bedrock differences before anyone follows them.

Next comes the question of where tools execute. An agent's built-in tools, called its agent toolset, run inside a sandbox. The developer picks that sandbox for every session, and there are two possible homes for it: the developer's AWS account or the developer's own machine.

Three AWS services can take part along the way:

1. Amazon Bedrock AgentCore Runtime executes the built-in tools in the developer's AWS account, and every session gets a container to itself.
2. Amazon Bedrock AgentCore Gateway is where agents get their MCP tools.
3. Amazon EventBridge Scheduler can launch sessions at scheduled times.

Two sessions that both use AgentCore Runtime therefore run their built-in tools in separate containers, while a third session can be pointed at a sandbox on the developer's machine.